Money, health, and message values in a widget made by Claude for iOS aren't hidden on a locked device just because Claude tried to mark them private. The marking is imperfect, so some values can be missed, and iOS has to be set to hide the marked ones. For these widgets (a beta on Pro, Max, and Ultra), that means opening Settings > Face ID & Passcode and switching off Lock Screen Widgets.